A `CLAUDE.md` file for Claude Code should be short and signal-dense, with a target of under roughly 200 lines. This markdown file carries a project's standing instructions, and every line in it is loaded into context on every request. Each line should therefore be worth its cost, which is the test to apply when deciding whether something stays in the file.